**Got a 403 when removing a workspace member. Where is the specific code?**

My script calls the Claude API to delete a member from a workspace and got a 403 back. Is there something more specific than the status that I can check?

**Answer:** Read `error.details.error_code` in the response body. The Claude API's beta Delete Workspace Member endpoint documents one specific code in that field: `sandbox_egress_restricted`, which comes with HTTP status 403.

That code is not the only possible failure. Like any method of the Claude API, `DELETE /v1/organizations/workspaces/{workspace_id}/members/{user_id}` can also return the general HTTP errors. Have your handler check whether `error.details.error_code` equals `sandbox_egress_restricted`, and keep a fallback branch for the other errors.